**Q: Our claude-for-manufacturing geometry estimate came back with some neat ideas under `cost_down_proposals`. I figured those are meant to be forwarded to the customer with the quote. Am I reading that right?**

That reading is mistaken. The geometry estimate is an internal estimating aid and never goes to a customer, and the contract names `cost_down_proposals` as included in that rule. A cheaper way to make the part is an idea for the estimator, not a change offered to the customer.

The same holds for the model the estimate describes. The plant generated it to estimate from, so it is neither the customer's design nor a proposal, and nothing in the estimate is sent.